**Q: I've started wrapping nearly everything in Claude Code in multi-agent loops, even tiny fixes. Is that the recommended way to work?**

No. Delba de Oliveira and Michael Segner, writing in the June 30, 2026 Claude Code article "Loop engineering: Getting started with loops," list picking the right primitive and the right model as a way to keep token usage under control. A primitive here means a Claude Code building block such as `/goal`, `/loop` or `/schedule`. Their point is that a small task has no need for several agents or for a loop at all, and that certain jobs can be handled by a model that is cheaper and faster. Size the machinery and the model to the task in front of you.